**Questions and answers: instructions after `/compact` in Claude Code**

**Does compaction remove my project's CLAUDE.md?**
No. After `/compact`, Claude re-reads the project-root CLAUDE.md from disk and re-injects it into the session.

**What about rules and files in subdirectories?**
Those return on demand. Rules with `paths:` frontmatter, which load when Claude works with matching files, load again when they are needed. A subdirectory's CLAUDE.md and its `.claude/rules/` files behave the same way.

**Claude stopped following an instruction right after I compacted. Why?**
There are two explanations. Either you gave the instruction only in conversation, or it lives in a file that loads on demand and that file hasn't loaded again yet.

**How do I make a spoken instruction last?**
Add it to CLAUDE.md. You can ask directly, for example "add this to CLAUDE.md," or edit the file yourself through `/memory`.

**I asked Claude to remember something. Where did it go?**
A request such as "always use pnpm, not npm" is saved to auto memory, the notes that Claude writes itself, and not to CLAUDE.md. Run `/memory` to open what has been saved. If the **Open auto-memory folder** option appears, select it: the notes are markdown files that you can read, edit, or delete.